The `--admin` flag of `ant auth login`, available in `ant` 1.39.0 or later, adds the privileged `org:admin` OAuth scope to the scopes that the login already requests. `ant` is Anthropic's CLI for the Claude API.

```sh
ant auth login --profile admin --admin --base-url https://api.anthropic.com
```

Because the existing scopes are kept, other commands keep working, unless the profile already stores `org:admin` alone. Here `--base-url` keeps the login off any proxy or gateway named in `ANTHROPIC_BASE_URL`.